Entries that present a team member's real `CLAUDE.md` file in the GitHub repository anthropics/claude-code-playground all follow one shared template. Those entries live in `claude-code/claude-md/`, one folder per file, and none has a format of its own choosing. The template that each of them follows is the repository's `_template/README.md` file.